**MCP connectors in Claude**

An MCP connector links Claude to an external service, such as your files, your calendar, an issue tracker, or an internal API. Through the connector, Claude can read from that service and also act in it. Each connector is a connection to an MCP server, and the service itself runs that server so that Claude is able to reach it.